**From nothing to a joined Zoom video session on Windows**

Getting a C++ program into a session with working callbacks takes five moves with the Zoom Video SDK for Windows: create, initialize, listen, join, and pump Windows messages. Creation yields an `IZoomVideoSDK*`, and joining yields an `IZoomVideoSDKSession*`. The listener, a delegate object for SDK events, is registered before the join. This order is the C++ quick start of the `video-sdk/windows` skill in the partner-built Zoom plugin.

```cpp
IZoomVideoSDK* video_sdk_obj = CreateZoomVideoSDKObj();                       // 1
ZoomVideoSDKErrors err = video_sdk_obj->initialize(init_params);              // 2
video_sdk_obj->addListener(myDelegate);                                       // 3
IZoomVideoSDKSession* session = video_sdk_obj->joinSession(session_context);  // 4

MSG msg;                                                                      // 5, inside the main loop
while (PeekMessage(&msg, NULL, 0, 0, PM_REMOVE)) {
    TranslateMessage(&msg);
    DispatchMessage(&msg);
}
```